**Decision guide: judgement calls when ticket-deflector turns down a refund**

Ticket-deflector is a skill in Anthropic's Small Business plugin (repository anthropics/knowledge-work-plugins). Its refund-denial example, `deny-refund-request.md`, settles four questions that come up when a customer's request falls outside the business's written policy.

**The customer is loyal and upset. Should the draft offer a refund anyway?**
No. A long order history calls for careful handling, and it does not permit an exception that the owner never wrote. If an exception is made, the owner makes it, after reading the draft.

**How does the owner learn that an exception is still open?**
A bracketed note on the draft presented for review says so. It names the policy under which the refund was declined and the article that supports the alternative remedy, then offers a rewrite. The sample note reads: "Refund declined per the 60-day policy. Warranty claim offered per the appliance warranty article. If you want to make an exception for her, tell me and I'll redraft."

**The owner approves the draft but adds a conditional promise. Where does it belong?**
It is recorded in the HubSpot notes and kept out of the customer email. The sample owner says, "Good. Send it, and if the claim gets denied I'll eat the repair cost." The second half is a new commitment, and logging it means it is on record if the warranty claim is denied.

**Should a refund confirmation appear before sending?**
Not for a declined request. The workflow has a refund approval prompt, but the example skips it because no refund is being issued. Its stated rule is never to show such a confirmation in this situation, since doing so invites an accidental yes.